`include_archived=true` makes the Claude Admin API list endpoints for Workload Identity Federation (WIF) service accounts, federation issuers and federation rules return archived resources, which they otherwise hide. The same endpoints accept two paging parameters. `limit` sets the page size, from 1 to 100, and defaults to 20. `page` is a cursor, and its value is the `next_page` field from the previous response.